**Troubleshooting: an MCP tool call waits on an elicitation answer that went to another instance**

*Applies to:* Model Context Protocol (MCP) servers running as several instances behind a load balancer and using the elicitation workflow that predates Multi Round-Trip Requests (SEP-2322, created 2026-02-03). An elicitation request is a request that the server sends to the client for more information while it handles the client's request.

*Symptom.* The user answers the elicitation request, yet the instance handling the tool call is still waiting for that answer and cannot send the result.

*Cause.* In the older workflow, the instance that received the tool call opened an SSE (Server-Sent Events) stream and sent the elicitation request on it. The client did not reply over that stream. It sent the elicitation response as a separate request, and the load balancer picked a destination for it completely independently of its first choice. Instance A could therefore be holding memory and waiting while instance B held the data. Only instance A could finish the job, because the tool call result went out on the stream that A had opened.

*Why it was hard to fix.* Instance A somehow had to discover a response delivered elsewhere, and that step requires statefulness on the server side.

*Remedy under the older workflow.* The main solution was a storage layer shared across all server instances, which let them match an elicitation response on one instance with the ongoing tool call on a different one.

*Remedy in the protocol.* SEP-2322 specifies Multi Round-Trip Requests, a simple way to handle a server-initiated request inside a client-initiated request that needs neither cross-instance shared storage nor stateful load balancing. Check the current MCP specification and its changelog for the exact requirements before changing an implementation.